Changing the provisioning mode to SCIM in a Claude Enterprise organization triggers a manual sync immediately. SCIM provisioning makes membership follow the identity provider (IdP), so this sync removes any member who is not in the IdP directory and adds any member who is in it. Before making the change, an admin should confirm that all existing members appear in the IdP directory. Group mappings can be configured only after this initial resync has finished.